Fitness instructors at Dana's studio want to open their live classes from the studio's own Mac app. Dana's engineer already has members entering classes with a meeting number and passcode, and he asks what an instructor needs in order to begin one.

Beginning a meeting is a separate flow in the macOS Join/Start Pattern example of the Zoom plugin, part of Anthropic's knowledge-work-plugins repository. In this Meeting SDK start flow, which is for the host, the backend provides two things: the host's `ZAK`, which is the host token, and a role-aware signature. The start flow then executes with that host token. The attendee flow asks the backend only for a short-lived signature, so the engineer extends the studio's backend to supply the `ZAK` and the role-aware signature for instructors, and has the app start the class with the token.